**Q: I assume the Zoom Team Chat chatbot example just returns a 500 whenever its webhook handler throws. Is that right?**

Not for every error. The catch block of `handleWebhook` in the Zoom plugin's Team Chat chatbot example separates two cases by looking at the error's message. When the message contains the word "signature", the response is HTTP 401 with a fixed body, `{ error: 'Invalid webhook signature' }`. Every other caught error produces HTTP 500, with the error's own message in the body.

```javascript
if (error.message.includes('signature')) {
  return res.status(401).json({ error: 'Invalid webhook signature' });
}

return res.status(500).json({ error: error.message });
```

Both errors thrown by the example's `verifyZoomWebhookSignature` function, "Missing signature headers" and "Invalid webhook signature", contain that word, so both lead to the 401.